The Anthropic webinar "Production-Grade Agents on Claude Sonnet 5: Live with Zed and ClickHouse" includes two live product demos. Zed gives one and ClickHouse gives the other. Each company shows Claude Sonnet 5 running inside its own product on real workflows, and each also presents the results that it is getting from the model. The webinar is available on demand.